**What Delete Invite returns**

Delete Invite, the Claude API's beta organization endpoint at `DELETE /v1/organizations/invites/{invite_id}`, responds with an object that has three fields. `type` gives the deleted object type and is always `"invite_deleted"`. `invite_id` is a string. `id` is also a string holding the ID of the Invite, but it is deprecated in favor of `invite_id`, whose value it always matches.